A brewery's developer wants a wiki page that shows which skills its Claude-based recipe planner has, and asks whether read-only access would expose their contents too. It would. On Claude Platform on AWS, the IAM action `GetSkill` authorizes four routes, and the last one returns skill bytes:

```text
GET /v1/skills/{id}
GET /v1/skills/{id}/versions
GET /v1/skills/{id}/versions/{version}
GET /v1/skills/{id}/versions/{version}/content
```

A principal with read-only access can therefore download skills, not merely enumerate them. Enumeration alone is `ListSkills`, which maps to `GET /v1/skills` and suits a simple index page. The remaining Skills actions write: `CreateSkill` (`POST /v1/skills`), `DeleteSkill` (`DELETE /v1/skills/{id}`) and `UpdateSkill`, which handles creating and deleting individual versions.